A veterinary network stores extra details, such as a pet's name, against callers in its Zoom call centre directory. Its developer, Fenna, wants to show all of those extra details for a caller and is hunting for a permission with "list" in its name.

Zoom Contact Center calls these address book custom fields, and the Zoom plugin's granular scopes reference in Anthropic's knowledge-work-plugins repository gives them no separate list scope. One granular OAuth scope, or permission string, `contact_center:read:address_book_custom_field:admin`, covers three endpoints: getting an address book's custom field, listing an address book's custom fields and listing a contact's custom fields.

Changes use other actions on the same resource:

```
contact_center:write:address_book_custom_field:admin
contact_center:update:address_book_custom_field:admin
contact_center:delete:address_book_custom_field:admin
```

These create, update and delete a custom field respectively. For her display, Fenna uses the `read` scope.